Where Amazon Bedrock may send a Claude Sonnet 5.6 request depends on the first part of the model ID. To hold traffic inside a single geography, the ID must carry the prefix for that geography, and this model might not accept the one used with your current model. Confirm the accepted prefixes ahead of the migration. Worldwide routing by AWS is what you allow with the `global` prefix, as in `global.anthropic.claude-sonnet-5-6`.